**Claude Code's feedback dialog failed and said something about not being signed in. Fix?**

Log in and resubmit. The message you hit starts with `Couldn't send feedback` and continues `: not signed in. Run /login, then retry.` At the Claude Code prompt, run:

```text
/login
```

After that, send your report again. The second step matters, because a `Couldn't send feedback` message means the feedback service never confirmed the report, and you should count it as not received. The same fix holds whether you opened the dialog with `/feedback`, `/bug`, or `/share`.